**Error codes of Get Bundle Repositories**

Get Bundle Repositories, the beta Claude API endpoint that lists the GitHub repositories a Claude Tag Bundle grants Claude access to, has four specific error codes. Every one of them comes with HTTP status 403:

- `api_key_scope_missing`
- `claude_tag_writes_not_enabled`
- `compliance_configuration_restricted`
- `organization_level_scoped_api_key_required`

The code is found at `error.details.error_code` in the response body. General Claude API HTTP errors can occur as well.